**Asked-for feedback and the closing nudge**

Whether a TRES user gets the full feedback flow right away depends on who raises the subject. A user who asks to give feedback goes straight into the guided flow at Step 1. Someone who is only wrapping up, saying "looks good", "thanks" or "that's all", receives a brief, unobtrusive prompt, and the longer flow follows only on opting in. These are the two operating modes of `tres-request-skill-update` in the TRES Finance plugin for Claude Code.